When Claude Code reads a file, makes an edit, runs a bash command or searches the web, the action shows up in the transcript, giving you an exact record of what Claude did. Every one of those entries is a call to a capability that Claude can invoke, and Claude Code's name for such a capability is a tool.